**The wait tool under the SDK tool runner**

The wait tool belongs to async tools, the Messages API feature that lets Claude keep working while a slow tool runs. Anthropic's SDK tool runner (beta), which executes tool calls automatically, doesn't support that feature. If Claude calls the wait tool, the runner replies with the error it uses for any unknown tool, for example:

```
Error: Tool 'wait' not found
```

Nor can a tool function in the runner return a result reporting that the tool is still running.